**Q: My QuickBooks export has two Office Depot rows on the same date with different amounts. That means I got entered twice, doesn't it?**

Not necessarily. The gotchas reference of the month-end-prep skill, in Anthropic's small-business plugin, explains that a single purchase split across multiple general ledger (GL) categories shows up in a QuickBooks export as multiple rows with the same vendor and date but different amounts. Such splits share one transaction id, `TxnID`, and are never duplicates. The reference's example is Office Depot USD 47.50 and USD 62.50 on March 12, which are two parts of one USD 110 purchase divided between "Office Supplies" and "Equipment." Flagging splits as duplicates, it says, sends the owner on a wild goose chase.